**Sequence: from diligence to .docx in the cease-desist skill's send mode**

The ip-legal plugin in Anthropic's claude-for-legal repository sets an order of events for `/ip-legal:cease-desist --send`.

**Step 5.5, diligence.** Research on the counterparty is presented to the user before any drafting.

**Step 6, drafting.** The letter is built in 13 parts, in this order: sender/letterhead and date, recipient block, Re: line, opening, the right, the infringing conduct, the legal basis, the demand, the deadline, consequences of non-compliance, preservation demand, reservation of rights, signature block.

**Step 7, the loud gate.** The draft is not yet shown. Claude is told first to display, word for word, a notice headed "BEFORE THIS DRAFT GOES ANYWHERE". Its lower fields name the approver taken from the cease-and-desist row of the approval matrix in the user's practice profile. They list any automatic escalations, such as a customer, a bigger counterparty, a patent or a press-attracting matter, and report whether the parallel path for marketplace conduct is filed, queued, declined or not applicable.

**Still at Step 7, for non-lawyers.** The gate gains a question about whether an attorney has reviewed the letter, plus a one-page brief to take to one. The brief covers parties, rights asserted, infringing conduct, demand, posture, flagged risks, what could go wrong and specific questions. Referral pointers follow: the state bar in the US, the SRA/Bar Standards Board in England & Wales, the Law Society in Scotland, NI, Ireland, Canada and Australia, and rosters kept by the ABA IP section, state IP associations and CIPA/ITMA (UK).

**After engagement.** Only an explicit response from the user permits writing the .docx or marking the draft ready. The skill calls a blank acknowledgment "worse than no gate."